Supporting the summary tables, being available for regulatory inspection and revealing patterns in individual participants are the three purposes of a protocol's participant-level listings. Placed in appendices, they are ordered first by treatment group, next by subject ID and last by visit or date. Six categories are listed: demographics, adverse events, concomitant medications, laboratory data, efficacy endpoints and protocol deviations. Within adverse events, there are distinct listings for serious events (SAEs), events leading to discontinuation, and deaths, which include narratives. Anthropic's clinical-trial-protocol skill (life-sciences repository) specifies this as section 9.4.8.